**Is Anthropic's Usage and Cost API only for billing people, or is it useful to me as an engineer?**

Engineers have several uses for it. With the Usage and Cost API (legacy, supported for Claude Console organizations) you can monitor product performance, measure whether a change to your system improved it, and set up alerting. It also helps with rate limit optimization: the data lets you tune features such as prompt caching, or particular prompts, so that you use your allocated capacity efficiently. Finally, it allows deeper data analysis than the Claude Console offers. For a new integration, use the Usage and Cost Analytics API, which is in beta.